Qualifying for both HIPAA readiness and zero data retention is possible even when tool input leaves the server before Claude has finished writing it. One caveat is attached, and it belongs to the zero data retention side: Covered Models are subject to restrictions there. The HIPAA status is listed simply as Eligible. The Claude Platform feature that holds these two statuses is called fine-grained tool streaming.